A brand that wants to handle influencer marketing, campaigns built on user-generated content (UGC), or affiliate programs from Claude can find a plugin for those three areas in the Claude marketplace. The listing sits at claude.com/marketplace/plugins/hermoso-creator-campaigns and carries an "Add to Claude" button. The plugin on that page is named Hermoso Creators & Affiliates.